Testing an iOS app with Claude Code in Claude Desktop does not require turning on computer use or handing Claude control of your screen. When the task is running or testing an iOS app, the Code tab relies on a pane built for that job, which functions whether or not computer use is enabled. That pane is the iOS Simulator pane.